**Memory files: secrets and personal data**

Memory files are the files that Claude writes through the Claude API memory tool, and they persist between sessions. API keys, passwords, tokens and other secrets must never be stored in them. Personally identifiable information (PII) falls under a different rule: treat it with caution, and check data privacy regulations such as GDPR and CCPA before persisting user data.